Code Mode, a kind of Claude Code session that is distinct from one using the ordinary tools, received three additions in version 2.1.339: Remote Control, the `/background` command and the `/fork` command. Resuming changed as well. If a Code Mode session is resumed somewhere Code Mode is off, it usually moves to the ordinary tools for good, where earlier versions refused it.